**Where do technical constraints go in the re:Invent 2025 coding agent demo's BUILD_PLAN? Things like test tooling and what to build first.**

They belong in `<key_implementation_notes>`. In prompts/BUILD_PLAN_TEMPLATE.md, part of Anthropic's archived riv2025-long-horizon-coding-agent-demo repository, this section exists to capture important technical decisions and constraints. The template lists five kinds of content for it: critical implementation paths the agent should follow, the recommended implementation order (which layers to build first), the monorepo structure and its build dependencies, performance considerations, and the testing strategy. For testing, it asks about unit, integration and e2e (end-to-end) tests and which tools to use.